The `auto` permission policy in Claude Managed Agents can still hand a decision back to the client. When it reaches no determination on a tool call, that call pauses with evaluated permission `ask`, the same value produced under the `always_ask` policy. An agent configured with `BetaManagedAgentsAutoPolicy::with()` in the beta PHP SDK (1.0.0 or later) therefore needs an event loop that answers paused calls. For unattended runs, the answer is `deny`.